**What does the Files API cost?**

*Before I build on the Claude Files API, I'd like to know what I'll be billed for. If I upload a document once and reference it by ID later, is the reuse free too?*

The file operations cost nothing, but using the content in a request does. Uploading, downloading, listing, getting metadata and deleting files are all free.

Billing applies when file content is used in a Messages request: that content is priced as input tokens. Referencing a document by its `file_id` saves you from re-uploading it with each request, but it doesn't make the content free. For example, uploading a PDF and listing your files incurs no charge, while a Messages request that includes the PDF through a `document` block pays for it as input tokens.